# Briefing: Accounts and Deal Registrations in the Zoom Commerce API

This briefing covers two tags of the Zoom Commerce API, Account Management and Deal Registration, as inventoried by the Commerce reference in the partner-built Zoom plugin of anthropics/knowledge-work-plugins. Operation IDs follow each endpoint in parentheses.

**Account Management.** Two operations write data and two read it. An end customer account is created through `POST /commerce/account` (`createAccount`). Contacts are added through `POST /commerce/account/{accountKey}/contacts` (`addAccountContact`), which works for an existing end customer or for your own account. On the reading side, `GET /commerce/accounts` (`getAllAccounts`) returns the list of all accounts associated with a Zoom Partner/Sub-Reseller, by account type. A single account's details, whether it belongs to a Zoom Partner, a Subreseller or an End Customer, come from `GET /commerce/accounts/{accountKey}` (`getAccountDetails`). The POST paths use `account` and the GET paths use `accounts`.

**Deal Registration.** A partner's new deal registration is created with `POST /commerce/deal_registration` (`createDealReg`), and `GET /commerce/deal_registrations` (`getAllDealRegs`) returns all of the partner's valid deal registrations. The tag also holds `GET /commerce/campaigns` (`getCampaigns`), which retrieves all valid Zoom Campaigns that a deal registration can be associated with.

One path, `/commerce/deal_registrations/{dealRegKey}`, serves two methods. A GET (`getDealRegDetails`) fetches a deal registration's details by registration number. A PATCH updates an existing deal registration, and its operation ID is `Updatesanexistingdealregistration`, a run-together sentence unlike the camelCase IDs of the other four operations in the tag.